**Why Access Transparency signing keys are published outside the API**

The Access Transparency log, a beta feature read through Anthropic's Compliance API, is an append-only record of an organization's Access Transparency events. As the log grows, Anthropic signs checkpoints, which are short statements that commit to every entry so far through a Merkle tree hash. Trust in a checkpoint therefore depends on trust in the key that signed it.

A verifier may hold a key that it saved from an earlier `GET /v1/compliance/transparency_log/keys` response, or a key that its tooling pins. To let either kind be checked independently, Anthropic lists the fingerprint of every checkpoint-signing key in the "Published key fingerprints" table of its documentation. The table sits outside the API, so the path that serves checkpoints and keys cannot alter it.

The table outranks the endpoint. If the keys endpoint returns a key that the table does not show, that key is not legitimate. Retiring a key does not remove its row: it remains, together with its service dates.

The key marked as the current signing key has these properties:

- Algorithm: `ecdsa_p256_sha256`
- Key hash: `1dff5fe4`
- SHA-256 fingerprint: `1dff5fe420d49743fe444a04fc17f818eea856699dec2ebbc24df15602c74a58`
- Signing since: 2026-08-17

The key hash is the first 4 bytes of the fingerprint. It selects which key matches a signature line and is not an identity.

Planned new keys are announced ahead of use. Anthropic adds one to the table 30 days or more before it signs its first checkpoint. When the change is a planned rotation, the `log_keys` array returned by the keys endpoint also includes the new key throughout that notice period.